A `3xx` response from a Claude Managed Agents (beta) webhook endpoint sets that endpoint to `disabled` on the first attempt, since Anthropic never follows redirects. The machine-readable `disabled_reason` becomes `auto-disabled: endpoint URL returned a redirect (3xx)`. When the receiver moves, add an endpoint that has the new URL and the same event types, and then delete the old one. Update `ANTHROPIC_WEBHOOK_SIGNING_KEY` too, as the replacement comes with a signing secret of its own.